**Isn't the halo just marking the worst-fitting point?**

*Q: On the regression canvas Claude built, I figured the halo highlights whichever point is farthest from the line. But it grew around a point sitting right on the line. Bug?*

That's the expected behavior. In the Claude Academy regression example, where Claude builds an interactive scatter in a Claude.ai chat, the influence toggle draws a halo around the point that the fit depends on most. How much the fit depends on a point and how far off that point is are two separate questions. Drag a point out to the edge and its halo grows even when it lies exactly on the line. The canvas has a separate residuals toggle, so you can compare the two ideas while dragging.